**Why `chown` and `chmod` are the wrong repair for an SSH host's Claude settings file**

An account that already has a file open can keep writing to it after its owner or mode changes. For that reason, `chown` and `chmod` should not be used on an existing `/etc/claude-desktop-ssh/settings.json`, whatever the error details propose. Until this time-limit file and its parent folders satisfy their conditions, Claude Desktop's remote server on the SSH host won't start new Claude Code engines. Users see the card `Couldn't start Claude Code on <host>`, which asks them to send the details to their IT team.